A sewing-pattern shop has its agent grade a dress pattern into twelve sizes and then be judged against a defined goal. Eleven size files exist, the agent seems calm, and no verdict has arrived. The developer suspects a lost event.

The likelier cause is an open script. The shop defined an outcome with `user.define_outcome` in a Claude Managed Agents session with async tools, the create-time setting that lets the agent keep working while calls run. In such a session the outcome evaluation waits until no script is open, or until a stop ends the turn.

Check whether a script is still working on the twelfth size, or whether one of its calls is waiting for the shop's code to send a result or an approval. A call can wait even while the session is `running`, so search the event history for unanswered calls and answer them.